**Mod sharing in the `plugin-authoring` skill**

`plugin-authoring` is a skill built into Claude Code, and version 2.1.300 (October 14, 2026) improved how it handles sharing a mod. Claude scans the mod's files for keys before it opens them. When the folder to be scanned lies outside the project, Claude asks first instead of scanning it right away.